For filling a plan with products, the `planning-goals` skill in Anthropic's anthropics/commerce-agents repository tells Claude to give each step its own search and send all the searches in one round. Quantities are sized from the framing facts (the goal, who it involves, where, when and the budget), and the number sized for is written into the plan. A step the customer already has covered is marked as covered, with no search and nothing to buy.